**Q: What is the riv2025-long-horizon-coding-agent-demo meant to prove?**

According to the repository's ONBOARDING.md, it demonstrates long-horizon agentic software engineering. The guide uses that phrase for an AI agent that can independently navigate a development workflow lasting multiple hours and spanning multiple phases, without human intervention. The phases it lists run in this order: infrastructure → backend → frontend → tests → deployment.

The agent does this work with real development tools, and the guide names Git, CDK, Playwright and DynamoDB among them. The repository, anthropics/riv2025-long-horizon-coding-agent-demo, was built for the AWS re:Invent 2025 demo and has since been archived, so it serves as reference code and is no longer maintained.